**Decision guide: direct Claude access or sampling for an MCP server**

An MCP (Model Context Protocol) server that needs text generation has two ways to get it. A typical case is a research tool that collects Wikipedia results and has to summarize them into a report. The server can be given direct access to Claude, or it can use sampling, where it generates a prompt and the connected MCP client calls Claude and returns the results.

**What does direct access ask of the server?** It works, but it adds significant complexity. The server must hold its own API key, handle authentication, manage costs and implement all of the Claude integration code.

**What does sampling change?** The AI integration moves out of the server and into the client. That is often a small burden for the client, which in many cases already has the necessary connections and credentials in place.

**Who pays for the tokens?** Under direct access, managing the cost is the server's job. Under sampling, the cost and the responsibility for generating text shift to the client, and the client pays for token usage.

**Is the server publicly accessible?** This question matters most, because sampling is most valuable for public MCP servers. A public server that calls Claude on its own account would let random users generate unlimited text at the owner's expense. With sampling, each client covers its own AI usage and still benefits from what the server does.

| Question | Direct access | Sampling |
|---|---|---|
| Who calls Claude? | The server | The client |
| Does the server need an API key? | Yes | No |
| Where does the Claude integration code live? | In the server | In the client |